**The stale-reference error result (browser use tool)**

A stale or unknown element reference is one of the common failures in the Claude API's browser use tool (`browser_toolset_20260801`). A reference such as `ref_3` identifies an element on a webpage. If your executor, the application code that runs browser calls, cannot find that reference on the current page, it returns an error `tool_result` that names the reference and says how to get fresh ones:

```json
{
  "type": "tool_result",
  "tool_use_id": "toolu_01D7FLrfh4GYq7yT1ULFeyMV",
  "toolset_name": "browser",
  "is_error": true,
  "content": "Error: ref_3 is stale or not found on the current page. Re-read the page to get fresh references."
}
```